**True or false: five claims about the Ruby and C# tool runners**

The tool runner is a beta SDK helper that runs the tool-calling loop and, by default, appends each assistant message and its tool results to the history. "Taking over" means that your code modifies the history and the runner skips that append for the turn.

**1. After Ruby's `next_message` returns, the caller must add the tool result.** False. The method steps the runner by one turn, and both the assistant message and the tool result have been appended by the time it returns.

**2. Ruby's `feed_messages` always takes over message history.** False. It takes over only when called inside an `each_message` or `each_streaming` block. In the code below it sits after a `next_message` call, outside any such block, so it only injects a follow-up.

```ruby
message = runner.next_message
runner.feed_messages({role: "user", content: "Also check Boston."})
runner.run_until_finished
```

**3. Reassigning `runner.params[:messages]` inside a Ruby `each_streaming` block takes over.** True. The same holds inside an `each_message` block.

**4. After `PushMessages()` in C#, the runner still executes the tool that Claude called.** False. Once `PushMessages()` or `SetParams()` flags the state as modified, that turn's tool calls are not run. Execute the tool yourself, for example with `await getWeatherTool.ExecuteAsync(toolUseBlock, default)`, where `toolUseBlock` is the tool call taken from the message. Then push the assistant message and the tool result together, or the conversation will not move forward.

**5. In C#, changing state forces another iteration.** False. The runner exits after any stop reason other than `tool_use`, `pause_turn` or `compaction`, modified state or not. C# code should therefore change state only on `tool_use` turns.